**I use Claude Code's Chrome integration for web testing, but my next task lives in a desktop app on my Mac with no web version. Can the Chrome extension click around in that too?**

Look at computer use instead. It's the Claude Code feature that controls native macOS apps, and it's the option for a task that can't be done in a browser.

The Chrome integration, which connects Claude Code to the Claude in Chrome extension, handles browser automation: testing web apps, reading console logs, filling forms and extracting data from pages in a visible Chrome window. Keep using `claude --chrome` for that work, and turn to computer use for the native Mac app.